`~/.claude.json` and a project's `.mcp.json` can define MCP servers, and Claude Desktop doesn't copy the servers in either file from your computer to the remote machine of an SSH session. Since Claude Code runs on that remote machine, add the servers to the same file there. Install the commands that those servers run on the remote machine too, and then start a new session.